The SDK work poller and the session tool runner are the two narrower helpers for self-hosted environments in Claude Managed Agents (beta). The poller is `work.poller()` in Python, `new WorkPoller()` in TypeScript and `environments.NewWorkPoller()` in Go. It polls the work queue and hands over each claimed session, leaving the handling to you, such as launching a sandbox. The tool runner is `client.beta.sessions.events.tool_runner()` in Python, `client.beta.sessions.events.toolRunner()` in TypeScript and `client.Beta.Sessions.Events.NewToolRunner()` in Go. Given a session ID and a tool list, it runs one session's tool calls after the work has been claimed.